The **Turn on file checks (beta)** procedure for Inference hooks in Claude Enterprise starts on your AI security server. Add rules for file frames, the messages that request a verdict on a file, and have the server answer prompts as well. Trial the rules, then turn on **Check files** and confirm. If needed, change **Largest file size (MB)** or **File verdict timeout (ms)** and click **Save changes**. A server that skipped the update normally allows every file, since the protocol tells it to allow frame types that it doesn't recognize, and no **Failure handling** setting prevents that.